Anthropic's Commercial Terms of Service govern use of the Claude API. They apply regardless of who the user is: a person acting as an individual is subject to them, and so is a person representing a company. For example, a solo hobbyist calling the Claude API and an engineer calling it on behalf of an employer both fall under the Commercial Terms of Service.